Two colleagues at a freight-tracking company disagree about a delay-explainer agent they just created from a repository file with `ant apply` (available in `ant` CLI 1.30.0 or later). One wants to try it straight from her terminal. The other assumes that, since the command line created the agent, their backend will have to shell out to `ant` whenever a customer asks about a shipment.

She can do what she wants, and he can skip the workaround. An applied agent is run by starting a Claude Managed Agents session, and that session can be started from either the `ant` CLI or a Claude SDK. The terminal route serves her quick trial, while the backend starts its sessions through an SDK in application code.

Both can look up the agent's ID in `claude-lock.json`, the lockfile that also records the organization and workspace where the agent lives.